Two Genie-related connectors link Claude to Databricks, and their scope differs. For questions that concern a single Genie Agent, formerly called a Genie Space, there is the Genie Agent Server connector. For questions answered across the Databricks workspace, Claude connects to Databricks's Genie One MCP server. The way to reach Genie One is the separate Databricks Genie connector, which is listed in Claude's connectors directory.